**I've heard the La Growth Machine extension for Claude isn't read-only and includes tools for sending messages too. True?**

True. The tool list for the La Growth Machine extension includes two sending tools, one named for each channel: `send_linkedin_message` and `send_email_message`. It also includes four tools for managing the state of a conversation, arranged in two pairs. The snooze pair is `snooze_conversation` and `unsnooze_conversation`, and the archive pair is `archive_conversation` and `unarchive_conversation`. These six sit alongside the extension's retrieval tools on La Growth Machine's listing in the Claude marketplace.